**Where exactly does Claude fit into Checkmarx's products?**

Claude supplies the reasoning in three parts of the Checkmarx application security platform. The first is Checkmarx Fusion, a hybrid code security engine. The other two are agents: Triage Assist, the prioritization agent, and Remediation Assist, the fix agent. These line up with the jobs that Checkmarx's Claude Marketplace listing names for the platform, which are finding, prioritizing, and fixing vulnerabilities before code ships. Fusion is used for detection, Triage Assist ranks the findings, and Remediation Assist produces fixes for review.